The `resources` array passed to `sessions.create()` in Claude Managed Agents (beta) accepts more than one `github_repository` entry. Each entry describes a single repo to clone into the session container, so a session that needs two repositories carries two entries. This TypeScript example mounts a frontend and a backend together:

```ts
const session = await client.beta.sessions.create({
  agent: agent.id,
  environment_id: envId,
  resources: [
    { type: 'github_repository', url: 'https://github.com/owner/frontend', authorization_token: process.env.GITHUB_TOKEN },
    { type: 'github_repository', url: 'https://github.com/owner/backend', authorization_token: process.env.GITHUB_TOKEN },
  ],
});
```